# Troubleshooting entry: Claude Code errors that a follow-up prompt resolves

For the Claude Code messages below, the recovery is a request to Claude. The wording of that request depends on the message.

**Symptom:** `no longer leads where it did`, or `Could not confirm that working directory "<cwd>" is the directory that this command was permission-checked in`. In the second message, `<cwd>` stands for the working directory.

**Fix:** Ask Claude to try again. Nothing about the request has to change.

Sample prompt: "Please try that again."

**Symptom:** `The following domains are not accessible to our user agent`. This text comes from the API while Claude is running a web search, and it lists specific sites.

**Fix:** Ask for a new search that omits the listed sites. Unlike the previous case, the retry here is a narrower version of the original request.

Sample prompt: "Search again, without the sites listed in that message."

**Symptom:** `File starts with the UTF-16LE byte-order mark (FF FE) but has an odd number of bytes`. The byte-order mark is the pair of bytes `FF FE` at the start of the file.

**Fix:** Ask Claude to correct the file's length, and to do it with a shell command. This request targets the file itself, so it is a separate task from the change you first asked for.

Sample prompt: "Use a shell command to fix the length of this file."

These messages and recoveries hold in the Claude Code CLI, the Desktop app and cloud sessions.